Can any claude.ai subscriber connect an MCP server on a private network through a tunnel? No. Reaching a private Model Context Protocol (MCP) server that way requires Claude Enterprise, and certain compliance configurations, such as the HIPAA configuration, exclude it even there. An organization that meets both conditions still has to be given access. The feature with these limits is MCP tunnels in claude.ai.